The ip-legal `cold-start-interview` skill in Anthropic's claude-for-legal repository includes a warning for registered patent agents, who are registered before the USPTO but are not licensed attorneys. It tells them that doing substantive non-patent IP work means running a UPL (unauthorized practice of law) risk. The skill's advice is to keep such work tightly scoped to research notes for an attorney, and not to treat it as client advice.